Add Workspace To Service Account, the Claude API endpoint at `POST /v1/organizations/service_accounts/{service_account_id}/workspaces`, refuses archived resources on either side of the membership. When the workspace given in `workspace_id` is archived, the call returns HTTP 400. When the service account given in `service_account_id` is archived, it cannot be added to the workspace and the request is rejected.